A Code session that Claude Desktop on 3P starts in WSL may end up unsandboxed, with shell commands reading the Windows drives and writing beyond the approved folders, unprompted in Auto or bypass mode. Having bubblewrap and socat in the distro does not prevent this. The cause is another settings source replacing Desktop's session settings: server-managed settings for Claude Code, managed settings inside the distro, or a Windows policy using `wslInheritsWindowsSettings`. Desktop's settings survive when the source in force sets `parentSettingsBehavior` to `merge`, yet that source remains able to undo them. The folder list bypassed in this case is `allowedWorkspaceFolders`.